**Checks before moving scheduled deployments to your server**

Scheduled deployments are more constrained on a self-hosted Claude Managed Agents server than on the hosted service. Two things need checking before you depend on them: what a scheduled deployment is able to use on your server, and the circumstances in which runs are late or skipped. Don't assume that a schedule built for the hosted service carries over unchanged.